Sizing a government contracting (GovCon) market, analyzing buyers or vendors, and working with forecasts, recompetes or recurring intelligence are the needs assigned to one skill in the GovTribe plugin, which is listed in the Claude marketplace on claude.com. Capture work for a specific pursuit is excluded by that skill's description, and so is the drafting of proposals. Its name is `govtribe-market-intelligence`.